An IT administrator at a design agency hears that staff will hand coding tasks to Claude from Slack. Her first questions are practical. Which machine runs the work, does she have to stand up a server, and whose name is on the actions?

Claude Tag, Anthropic's hosted Slack app, takes care of hosting. Each Slack thread gets a Claude Code session, and that session runs in a sandbox Anthropic runs, or in the environment the organization pins. It does not run on an employee's machine. The session works under an agent identity of its own. In a channel, that means service accounts an admin provisions, while a one-to-one direct message runs on the employee's claude.ai account. A Slack bot built on the Claude API differs here, because the agency's own team would write and host it.